**Pasteapp: A Bridge Between Paste and AI Tools**

Pasteapp is a plugin listed in the Claude marketplace. Its listing describes it as a "Local MCP server bridge for Paste." Through that bridge, AI tools can reach two things: the clipboard history on a user's Mac and the user's pinboards.

Claude is not the only tool the plugin serves. The listing names four clients, Claude Desktop, Claude Code, Cursor and Codex, and adds that other AI tools can be given the same access.

The developer is Paste Team ApS, whose website is https://pasteapp.io. In the Claude marketplace, plugins carry a developer tier, and Pasteapp holds the tier called Verified. A Verified plugin comes from a developer whose identity Anthropic has verified, so in this case the label means that Anthropic has confirmed who Paste Team ApS is.

The marketplace page also has a Tools heading. For Pasteapp it contains a single entry:

```
paste_status
```

The listing gives the tool's name without describing its behavior. An "Add to Claude" link on the same page is the listing's route for adding the plugin.